**If I downgrade to a cheaper Claude model, do I lose tool use or non-English support?**

*My app handles Spanish and Japanese messages, reads screenshots and calls a few tools. I figured the smaller models drop some of that.*

They don't. Every current Claude model, namely Claude Fable 5.2, Claude Opus 5.6, Claude Sonnet 5.6 and Claude Haiku 5.5, accepts both text and images as input, produces text as output, has multilingual capabilities and supports tool use. Your screenshots, your Spanish and Japanese traffic and your tool calls all fall within that shared set. Moving between Claude Sonnet 5.6 and Claude Haiku 5.5, for instance, removes none of those four capabilities.